A legal operations lead is sorting the quarter's board paperwork and wants to know which items are everyday business likely to match something the company has signed before.

Anthropic's claude-for-legal repository answers this in the corporate-legal plugin's written-consent skill, which drafts unanimous board or committee consents. Its category "Routine — direct precedent likely" lists these actions:

- Officer appointment or removal
- Equity grant (option, RSU, restricted stock) to existing plan participants
- Bank account authorization or signatory update
- Approval of a contract below a material threshold
- Annual authorization resolutions, such as tax matters and benefits plans
- Intercompany loan or services agreement at arm's length terms
- Registered agent or registered office change

The qualifiers matter. An equity grant is routine when it goes to existing plan participants, while an equity issuance to a new investor belongs to the skill's review-flag category.